To keep its database keys tidy, a courier dispatch app trims the first few characters off every external identifier before storing it. Later it uses the stored value to look up the route sheets an agent generated, and the lookup does not work.

The trimming is the problem. When listing the files of a Claude Managed Agents (beta) session, the `scope_id` filter must be the ID that `sessions.create()` returned, passed verbatim. These IDs look like `sesn_011CZx...`, and the API validates the prefix, so the `sesn_` part has to be kept. Store `session.id` unchanged and hand it straight to the TypeScript call:

```ts
client.beta.files.list({
  scope_id: session.id,
  betas: ["managed-agents-2026-04-01"],
})
```

The `betas` entry is required because `client.beta.files` does not add that header, and `scope_id` needs `@anthropic-ai/sdk` 0.88.0 or later.